**How to spread Claude Code plugin commands across several directories**

These steps follow the component-patterns reference in the plugin-structure skill of Anthropic's plugin-dev plugin. They concern the plugin manifest, `.claude-plugin/plugin.json`.

**Step 1: Pick a layout.** Separate directories per command type form the categorized structure. It is recommended for 15+ commands, clear functional categories or different permission levels. It keeps commands organized by purpose, is easier to maintain and lets access be restricted by directory. Nested subdirectories form the hierarchical structure, which is recommended for 20+ commands, multi-level categorization or complex workflows.

**Step 2: List the directories in the manifest.** For a categorized plugin with core, administrative and workflow automation commands, name each directory in the `commands` array:

```json
{
  "commands": ["./commands", "./admin-commands", "./workflow-commands"]
}
```

For a hierarchical plugin, give every subdirectory as a custom path, because Claude Code doesn't support nested command discovery automatically:

```json
{
  "commands": ["./commands/ci", "./commands/deployment", "./commands/management"]
}
```

**Step 3: Know when the manifest is read.** At startup, Claude Code runs a five-step discovery phase. It first scans enabled plugins by reading each one's `.claude-plugin/plugin.json`. It then looks for components in default and custom paths, parses YAML frontmatter and configurations, and registers the components. The last step is initialization, which starts MCP servers and registers hooks.

**Step 4: Account for timing.** According to the reference, components are registered while Claude Code initializes, and registration does not go on continuously.